# The `anthropic-user-profile-id` header on Message Batches

`anthropic-user-profile-id` is an optional header on `POST /v1/messages/batches` in the Claude Message Batches API. Its string value is the user profile ID to which the batch's requests are attributed. Use it when acting on behalf of a party other than your organization. The header applies to every request in the batch, and an individual request is errored if its `user_profile_id` body field conflicts with the header.